**Q: I never logged out, I only ran `/login` in another terminal to use my other organization. Why did Remote Control in Claude Code disconnect?**

Switching counts too. If you sign in to a different claude.ai account or organization on the machine during a Remote Control session, and you make that switch outside the Claude Code session, Claude Code shows:

```text
Remote Control disconnected — signed-in claude.ai account or organization changed on this machine — run /remote-control to start a session for the current account, or /login to switch back, then /remote-control
```

Running `/login` in another terminal is one way to trigger it. Only Remote Control ends; your local Claude Code session carries on without it.